Amara, who maintains a newsroom's publishing tools, rewrote the instructions for @Claude in the morning. She then returned to a Slack thread from the previous day, tagged the agent, and saw no sign of her edits. She wondered whether the change had been saved at all.

The likely cause is the thread itself. @Claude is the agent that responds when tagged in a connected chat surface, backed by remote Claude Code sessions. According to the `config-guide` skill in Anthropic's claude-tag-troubleshoot plugin, configuration changes apply to new sessions only. Existing threads keep the configuration they were started with for their entire lifetime, so yesterday's thread will go on using yesterday's instructions. After changing profiles, plugins, repos or instructions, an admin has to start a fresh Slack thread to pick them up. Amara opens a new thread and tags @Claude there.